# Worked example: an evening report with a $20 limit per run

A team wants a Claude Managed Agents agent to write a report each evening at 8:00 PM New York time. They use a scheduled deployment (beta, header `managed-agents-2026-04-01`), which starts sessions on a cron schedule, and the Python SDK on the Claude API. The `client`, `agent` and `environment` objects already exist.

```python
deployment = client.beta.deployments.create(
    name="Evening report",
    agent=agent.id,
    environment_id=environment.id,
    initial_events=[
        {
            "type": "user.message",
            "content": [{"type": "text", "text": "Write the evening report."}],
        },
    ],
    schedule={
        "type": "cron",
        "expression": "0 20 * * *",
        "timezone": "America/New_York",
    },
)

updated_deployment = client.beta.deployments.update(
    deployment.id,
    budget={
        "type": "limit",
        "max_list_cost": {"amount": "2000", "currency": "USD"},
    },
)
```

**Reading the schedule.** POSIX cron orders its five fields as `minute hour day-of-month month day-of-week`, so `0 20 * * *` means 20:00 every day. The team validated the expression in the Claude Console first. The timezone is an IANA identifier. Since matching follows the wall clock, the schedule stays at 8:00 PM local time when New York moves between EST and EDT.

**Reading the budget.** The string `"2000"` is in cents and equals $20. It can be confirmed through `updated_deployment.budget.max_list_cost.amount`. The same object, shaped like a session budget, could have been passed at creation.

**Estimating the week.** The cap is copied onto each session and is not a shared total. Seven runs can each spend up to about $20 USD, or roughly $140 together. If Tuesday's session reaches the cap in list cost, it pauses with `budget_reached`, while Wednesday's session starts with its own $20 cap.